# Decision guide: whose backing do you need to advance in MCP?

Each step up the Model Context Protocol (MCP) project's ladder needs different supporters. These rules come from SEP-2148, the MCP Contributor Ladder, a Final process proposal created on 2026-01-15. Its timelines are minimums, and exceptions need explicit Core Maintainer approval with a documented rationale.

**If you want to become a Member:**
- With a Core Maintainer or Lead Maintainer (a project founder's role) behind you, one sponsor is enough.
- Otherwise, find two existing Members or Maintainers who come from different organizations.
- Sponsorship alone is insufficient. You need 2-3 months of active participation, multiple code, documentation and/or community contributions, at least one merged pull request or accepted contribution, ongoing engagement, and GitHub two-factor authentication. No existing Member may object within 7 days.

**If you are a Member who wants to become a Maintainer:**
- Ask an existing Maintainer or a Core Maintainer to sponsor you. A fellow Member is not among the listed sponsors at this step.
- Core Maintainers grant the approval.
- Any contribution pathway can lead here, and your scope will match the type of work you do.

**If you are a Maintainer considering Core Maintainer:**
- One route is nomination by a majority of Core Maintainers followed by Lead Maintainer approval. The other is direct appointment by Lead Maintainers.
- Candidates need 6 months or more of sustained contribution as a Maintainer or in similar roles, sound judgment on complex project-wide decisions, trust across organizational boundaries, and deep commitment to MCP's long-term success.
- Core Maintainers should also weigh whether their composition reflects the wider ecosystem, including enterprise adopters running MCP in production.